**Turning on prompt caching with one argument**

A Python developer who sends the same 50KB of context to `claude-opus-5-6` again and again can start caching by adding a single keyword argument beside `model` and `max_tokens`. The Claude API picks the last cacheable block and caches it. This mode is called automatic caching, and the argument is a top-level `cache_control` set to `{"type": "ephemeral"}`.

```python
response = client.messages.create(
    model="claude-opus-5-6",
    max_tokens=16000,
    system=large_document_text,
    cache_control={"type": "ephemeral"},
    messages=[{"role": "user", "content": "List the open questions"}]
)
```